**`client.beta.memoryStores.delete` versus `client.beta.memoryStores.archive`**

`delete` and `archive` are two distinct beta methods for memory stores in the Anthropic TypeScript SDK. `delete` sends DELETE /v1/memory_stores/{memory_store_id} and returns a `BetaManagedAgentsDeletedMemoryStore`. `archive` sends POST /v1/memory_stores/{memory_store_id}/archive and returns the `BetaManagedAgentsMemoryStore` itself. Their arguments match: the `memoryStoreID` first, then an object of request parameters. The code writes that object's contents as `params` and the SDK client as `client`.

```ts
client.beta.memoryStores.delete(memoryStoreID, { ...params });  // -> BetaManagedAgentsDeletedMemoryStore
client.beta.memoryStores.archive(memoryStoreID, { ...params }); // -> BetaManagedAgentsMemoryStore
```